# The Post-hoc Analyzer in skill-creator

The skill-creator plugin, published in the anthropics/claude-plugins-official GitHub repository, is used to create new skills, improve existing ones and measure skill performance. One of its agents is the Post-hoc Analyzer, defined in `plugins/skill-creator/skills/skill-creator/agents/analyzer.md`. It analyzes the results of a blind comparison to understand why the winning skill won and to generate improvement suggestions.

The analyzer works second. A blind comparator first determines a winner, labeled A or B. The Post-hoc Analyzer then unblinds that result by examining both skills and both execution transcripts, the records of how each run proceeded. Its goal is actionable insight on two questions: what made the winner better, and how the loser can be improved.

The work is divided into eight steps. The first three are reading: the comparison result, then both skills, then both transcripts. The fourth analyzes instruction following. The fifth and sixth identify the winner's strengths and the loser's weaknesses. The seventh generates improvement suggestions, and the eighth writes the structured analysis to `{output_path}`.

That analysis is a JSON file with six top-level keys:

- `comparison_summary`
- `winner_strengths`
- `loser_weaknesses`
- `instruction_following`
- `improvement_suggestions`
- `transcript_insights`

Several keys match steps by name: `instruction_following` corresponds to the fourth step, `winner_strengths` and `loser_weaknesses` to the fifth and sixth, and `improvement_suggestions` to the seventh.